# Troubleshooting: a skill version upload to the Claude API returns 400 or 503

**Symptom.** A call to Create Skill Version, the beta Claude API method at `POST /v1/skills/{skill_id}/versions` that creates a new version of an existing skill, comes back with an error status.

**Where to look first.** Open the response body and find `error.details.error_code`. The errors specific to this endpoint are identified by that value. The HTTP status alone says too little, because five different codes share status 400.

**If the status is 400,** compare the value with this list:

- `claude_code_key_creator_not_member`
- `cmek_key_disabled`
- `cmek_key_network_blocked`
- `organization_on_hold`
- `storage_quota_exceeded`

**If the status is 503,** the one endpoint-specific code is `cmek_context_unavailable`. Three codes begin with `cmek_`, but they do not share a status: `cmek_key_disabled` and `cmek_key_network_blocked` arrive with 400, while `cmek_context_unavailable` arrives with 503. Match the whole string when you search logs or write a handler.

**If the failure matches none of the six codes,** remember that Create Skill Version, like any Claude API method, can also return the general HTTP errors. A failed upload is therefore not guaranteed to carry one of these six values.

**A check on the upload itself.** While investigating, confirm that the request meets the file rules. All files sent in the `files[]` form-data parameter must be in the same top-level directory, and a SKILL.md file must be present at that directory's root.